Two florists report failures in a card-message writer on the same morning. Both calls returned HTTP 400, but only one response names a specific code, so the on-call developer suspects two unrelated bugs.

One header explains both. In linked billing, the Claude Platform OAuth beta in which a customer's Claude organization pays for your Claude API requests, `anthropic-user-profile-id` carries the ID of the user profile that represents the customer.

- **Header left out** while `billing_policy` sets `bill_to: "user_profile"`: 400 `user_profile_required`. Requests that use the customer's access token are exempt from needing it.
- **Header present with a bad value**, either malformed or not one of your organization's user profiles: `400 invalid_request_error` with no error code.

For each florist, send that shop's user profile ID. A handler that matches only on error codes misses the second case.